An operations engineer at a logistics firm, Samuel, is extending a Managed Agents project. His plan involves several agents working together, notifications sent to his own server and a check on the project's vaults. The container that he scripts from still has a late-April 2026 build of Anthropic's command-line tool, and he asks which version he must move to.

The answer is `ant` CLI 1.7.0, released on 2026-05-06. That release added API support for Managed Agents multiagents and outcomes, for webhooks (notifications delivered to a server that he runs) and for vault validation. All four arrived together, so one update covers his list. A build such as 1.4.0 (2026-04-28), or even 1.6.0 (2026-05-05), comes before that support. Samuel should rebuild the container with `ant` CLI 1.7.0 or later.